**`CallToolResult` compared with returning a model alone (Python MCP SDK)**

`CallToolResult`, imported from `mcp.types` in the Python SDK for the Model Context Protocol (MCP), version 2.4.0 or higher, lets a tool send hand-formatted text alongside its structured content. Structured content is JSON that matches the tool's output schema. A tool that returns only its Pydantic model, such as an `Alerts` instance in the weather server tutorial, sends that model's JSON as the text. The tutorial's `get_alerts` tool chooses its own text this way:

```python
return CallToolResult(
    content=[TextContent(type="text", text=text)],
    structured_content=alerts.model_dump(mode="json"),
)
```